# How to Check a Market Researcher Draft Against Its Templates

The Market Researcher agent plugin, in Anthropic's anthropics/financial-services repository on GitHub, has a competitive-analysis skill with templates for deal tables, scenario tables and slides. The repository's README says every output is staged for human sign-off. A reviewer can compare a draft with the templates in four steps.

1. **Count the columns in the M&A table.** The template for mergers and acquisitions has six: Acquirer, Target, Date, Deal Value, Multiple and Rationale. Dates take the form MMM YYYY, and deal values take the form $X.XB. The Rationale cell should explain the strategic logic of the transaction.

2. **Read each deal multiple for its methodology.** The skill's schemas reference tells Claude to say how every multiple is measured, using "X.Xx EV/Revenue" or "X.Xx EV/EBITDA". Both ratios start from enterprise value (EV). One divides it by revenue, and the other by EBITDA (earnings before interest, taxes, depreciation and amortization). A number with neither label omits the methodology.

3. **Look for three scenarios.** The scenario analysis table has a Bull row, a Base row and a Bear row. Every row needs a percentage probability, a valuation expressed in billions of dollars, and key assumptions. Those assumptions are supposed to be specific and quantified.

4. **Inspect each slide from top to bottom.** The headline at the top should deliver an insight, and one that only names a topic does not match the template. Main content fills the middle. At the bottom, a footer gives the citation and its date in this pattern:

```
Source: [Citation] ([Date])
```